The /draft-response skill in Anthropic's customer-support plugin uses an output template that opens with four header fields placed above the draft response text: To, Re, Channel and Tone.

```
**To:** [Customer contact name]
**Re:** [Subject/topic]
**Channel:** [Email / Ticket / Chat]
**Tone:** [Empathetic / Professional / Technical / Celebratory / Candid]
```

The template offers three options for Channel and five for Tone. The customer-facing draft itself follows below these fields.